`Type()` is a method on API errors in the Anthropic Go SDK, added in version 1.38.0 on 2026-04-23. Its purpose is to identify the kind of error that occurred. The same release added a way to use structured outputs via `Schema any`, with automatic parsing (auto-parse).